The Windsor.ai for Web Analytics plugin for Claude offers two report commands:

```
/seo-report
/traffic-report
```

`/seo-report` produces an organic search report from Google Search Console, covering top queries and pages, movers, and pages with high impressions and low CTR (click-through rate). `/traffic-report` shows website traffic by channel for the last 30 days against the 30 days before, in sessions, users, engaged sessions and key events.